The `/new-sdk-app` command is the interactive project creation feature of Agent SDK Dev, a Claude marketplace plugin for building Claude Agent SDK applications in TypeScript and Python.

```
/new-sdk-app
```

According to the plugin's listing, the command does four things. It guides the user through setup, installs the latest SDK version automatically, configures environment files, and creates working examples that are tailored to the user's use case.